**Data that the application fetches on its own terms**

An app connected to a Model Context Protocol (MCP) server sometimes needs data for its user interface or as extra context for a conversation with Claude. In that case the timing of the fetch and the use of the data are both settled by the application's code, not by Claude or the user. The MCP server primitive built for this is the resource, which is why resources are called app-controlled.